**How do I express "25 US dollars" as a value for a Claude Managed Agents budget in Rust? I expected to pass a float like `25.0`.**

The Anthropic Rust SDK has a dedicated type for this, `BetaMonetaryAmount`, found in `anthropic::types::beta`. You construct it with `BetaMonetaryAmount::builder()` and set two things. `.amount(...)` takes a string holding the number of cents, and `.currency(BetaCurrency::Usd)` marks the value as US dollars. Twenty-five dollars is therefore the string `"2500"`:

```rust
use anthropic::types::beta::{BetaCurrency, BetaMonetaryAmount};

let cap = BetaMonetaryAmount::builder().amount("2500").currency(BetaCurrency::Usd).build();
```

To use the value as a session's limit, wrap it as `BetaManagedAgentsBudget::limit(cap)` and pass that to `.budget(...)` on `SessionCreateParams` when you create the session. Managed Agents is in beta.